**Isolating or clearing Code session cookies**

A user of Claude Desktop on third-party (3P) can stop Code sessions from sharing built-in browser sign-ins with tasks, which is what the **Shared** value does. To give every Code session separate sign-ins and cookies, the user picks **Per session**. To have them wiped when the app closes, the user picks **Until quit**, which is already the starting value on versions older than 20.10192.0 and in HIPAA-ready organizations on the Enterprise Admin Console. Both values belong to **Keep cookies** in the **Browser** pane's menu.